Hana runs a language school where classes of six students often split into pairs for conversation practice. For the school's Android app, she wants the screen to follow whoever is talking, to rearrange when the class divides, and to show students where things stand on recording.

The Zoom plugin's `video-sdk` skill describes a matching design, the education small-group Android client. It is the last of five Android scenarios for the Zoom Video SDK in this partner-built Claude plugin, found in Anthropic's `knowledge-work-plugins` GitHub repository. The app uses dynamic layouts, meaning screen arrangements that change, for the active speaker and for breakout-like flows such as Hana's pair work. It also surfaces the local recording policy and the consent state in the UI, so both are visible to people using the app.